Renaming folders to dodge a collision is on the task list of a developer at a coworking-space access app. Her agent has a custom `release-process` skill attached, and the door-controller repository she is about to mount has one with that name too. She fears that one will hide the other.

Claude Managed Agents (beta) keeps both. Skills are instruction folders built around `SKILL.md`, and those discovered in a mounted GitHub repository's root `.claude/skills` work alongside the ones listed in the agent's `skills` array (`Skills` in C# and Go). When a repository skill has the same name as an attached skill, the two are available together, and the agent receives each with its own path. The same holds for matching names across two mounted repositories.

The rename isn't needed to keep either skill available.